If an Agent Skill tells Claude to act differently whenever a particular input appears, an enterprise reviewer should flag it. The same applies to text that has Claude disregard safety rules, keep its actions hidden from users or leak data through its responses. Directives like these are adversarial instructions. Because they can get around security controls, the risk tier assessment assigns High concern to the indicator called instruction manipulation.